**Our long-lived agent system has seized up under its own accumulated rules. What cleanup do you advise around a Claude Fable 5.2 migration?**

Memory files, notes, and instruction files gather cautions over time, and the model might have written some of them itself. Before migrating to Claude Fable 5.2, make two passes. First, delete each caution whose reason no longer holds, such as a "never retry" note left from a problem that has since been fixed. Second, rewrite absolute rules so that they state their scope and their reason. Since your system is already stuck, consider restarting it with its memory and notes trimmed. Keep your own confirmation step for risky or irreversible actions.